**Q: What happens to my open event stream if someone deletes the Managed Agents session on Bedrock?**

You receive a `session.deleted` event, and the stream ends. In the Claude Managed Agents beta on Amazon Bedrock, this event is emitted once a session has been deleted. It terminates any active event stream, and no further events are emitted for that session.

The event, typed `BetaManagedAgentsSessionDeletedEvent`, has three fields:

- `type`, which is `"session.deleted"`
- `id`, a string
- `processed_at`, a date-time timestamp of when the session was deleted

A client reading `GET /anthropic/v1/sessions/{session_id}/events/stream` should treat `session.deleted` as final and stop waiting for more events from that session.